A freelance developer named Tomasz has a client who wants "something with Zoom" for a chain of yoga studios. He has installed the Zoom plugin for Claude from Anthropic's knowledge-work-plugins repository and wonders whether to begin with its REST API material.

The plugin's `build-zoom-rest-api-app` skill says he should begin elsewhere. It describes itself as background reference for deterministic server-side Zoom automation and resource management, and it says to prefer one of three other skills first: `plan-zoom-product`, `plan-zoom-integration` or `debug-zoom`. Routing to `build-zoom-rest-api-app` comes afterward, when endpoint-level detail is needed.

Tomasz has no product or design yet, so endpoint detail would answer a question he has not reached. He starts with `plan-zoom-product` or `plan-zoom-integration`. If that planning leads to a server-side API workflow, he then turns to `build-zoom-rest-api-app` for the specific methods and paths.